Channel first, then workspace, then Slack defaults, then anything wider such as the organization: that is the sequence in which Claude Tag Bundles are examined for a request in an Anthropic-hosted environment. A Bundle that a claude.ai rule applies in many channels counts at the channel step, and Slack defaults cover every workspace. As soon as one step has a matching allow or block entry or a matching Bundle credential, Agent Proxy stops checking. This sequence is called the order of precedence. It governs domain entries managed with the Claude Tag API, which is in beta for Claude Enterprise organizations only.